**Project ticket: make our support agent keep its reasoning on Claude Fable 5.1**

*Background.* Claude Fable 5.1 has preserved thinking: the Claude API checks replayed `thinking` blocks against the conversation that produced them, and editing earlier turns invalidates them. Our harness (the code that builds each request) already exists and may make such edits.

*Reading first.* Anyone new to the check should start with the `migrate` subcommand of `/claude-api`, which explains it and gives the append-only form of every edit. In the Claude Fable 5 to Claude Fable 5.1 migration it appears as Breaking change 3, a three-step check.

*Plan.* Run `/claude-api preserved-thinking-migration`, the scan, measure, fix and re-measure workflow for existing harnesses.

1. Agree on scope, a quality bar and a baseline before changing code.
2. Find the edits that our particular harness makes.
3. Confirm each edit using the response from the API itself, not by reasoning about the code alone.
4. Fix the edits singly, and confirm each fix from the API's response too.

Because this project has an eval, step 4 runs through the `hillclimb` subcommand. Its metric is the drop count. A round consists of one change, which is measured and then kept or reverted.

*Judging success.* Progress is reported per conversation: whether it broke, and at which turn. That count shows whether a fix worked. The share of passing requests is not the unit.

*Done when* the workflow's two deliverables are handed in:

- the break profile
- the changes